**Q: Search Console exports leave me juggling several CSV files. Can Claude Cowork help with that?**

A: Austin Lau, growth marketing lead at Anthropic, uses it for that purpose, as he described in his June 3, 2026 article. He has Claude Cowork connected to Google Search Console, where it pulls the data he cares about (queries, countries and pages) and reconciles it into a single sheet. Google's default for a manual export is one CSV per dimension, meaning a separate file for each of those breakdowns. For Lau's reporting, the connection replaces exporting a pile of CSVs and then building pivot tables or combining the files by hand.